Sadia Schwartz creates a Workspace with the Claude API and finds nothing in the response about where retained data goes, although a coworker's response had such a block. The block is `inference_data_privacy`, part of the `BetaWorkspace` object from the beta Create Workspace endpoint (`POST /v1/organizations/workspaces`). It describes where the Workspace's retained inference data and transcript copies go and whether Anthropic's human review applies. The API returns it only when the request carries this header value:

```
anthropic-beta: efs-2026-10-01
```

Even with the header, the object may be partial. `safeguards_storage` is included whether or not the organization has External Storage enabled. The other two fields, `human_review` and `transcripts_storage`, each show up only if the corresponding feature is enabled, so Sadia's code should treat them as optional.